**My HTTP wrapper does two things: manages custom skill definitions and creates agents that use them. Same headers for both?**

No, treat the two calls differently. Creating an agent in Claude Managed Agents is a beta operation and uses the `managed-agents-2026-04-01` beta header. The Skills API, which is the separate API for managing custom skill definitions, is out of beta and needs no beta header.

So in your wrapper, Skills API requests go out with no beta header. The agent creation request carries `managed-agents-2026-04-01`, including when its `skills` array points at a custom skill with an entry like `{"type": "custom", "skill_id": "skill_abc123"}`. In the Python and TypeScript SDKs, that agent call is `client.beta.agents.create`.